A Claude Tag admin, an Enterprise role held through the `Claude Tag Admin` permission, covers most of the Claude Tag admin page. This person can create and edit access bundles and attach them to the organization, a workspace, or a channel. They can change workspace and channel settings such as instructions and the default model, use the switches that turn Claude Tag on or off for every channel, a workspace, or a channel, and set a scope's guest setting to `Restrict` or `Channel only`. Managing channel managers is possible only if their role also sets Identity & Access to `Can manage`.